**Why workflow scripts end with `.filter(Boolean)`**

Results from a Claude Code dynamic workflow (a JavaScript script orchestrating subagents) can contain `null` gaps, and scripts clear them like this:

```javascript
const audits = await pipeline(found.files, file =>
  agent(`Audit ${file} for missing authentication checks.`, { label: file }),
)

return audits.filter(Boolean)
```

A gap appears where a subagent was stopped by you partway through, met an unrecoverable API error, or stalled on every attempt. The array holds these gaps because `pipeline()` preserves each one, and the `null` itself is what the affected `agent()` call resolved to.